The Owner of a catering company's Claude Enterprise organization has received a list of OAuth URLs for the menu-planning MCP server, which sits behind an MCP tunnel, and needs to know where to type them. They go into **Tunnel OAuth configuration**, a setting on a new custom connector.

1. In claude.ai, open **Organization settings > Connectors**. Remove any existing connector for this server; each member then has to connect again.
2. Click **Add** or **Add connector** and select the custom connector option, choosing **Web** if asked for a type.
3. Enter the URL and name, then choose the authentication settings.
4. Open **Advanced** if the dialog shows it. With OAuth as the **Sign-in method**, turn on **Tunnel OAuth configuration** under **OAuth client**.
5. Enter the values and any client ID, then click **Add**.

The values can't be changed afterwards.